A contracts attorney has two updates on his list: the team has revised its stance on audit terms in data agreements, and a new outside law firm has been engaged. He wants to know where each belongs in his assistant's settings.

In the practice profile of the privacy-legal plugin from Anthropic's claude-for-legal repository, the audit stance goes in the DPA playbook. That section holds the team's data processing agreement positions on sub-processor notice, deletion, audit, liability, international transfers and SCCs (standard contractual clauses), both as processor and as controller.

The law firm goes in People, which covers the DPO (data protection officer), privacy team, engineering liaison, outside counsel and escalation chain. Both sections appear on the map shown by `/privacy-legal:customize`, which tells Claude to handle one change at a time.